A support team lead cannot find an occasional contact's nickname in the main memory file and worries that it was never saved. In the memory-management skill of Anthropic's productivity plugin, that absence can be expected. `CLAUDE.md` is only the hot cache, a short working-memory file, and a nickname appears in its Key People list only if the person is among the top 30 contacts. The `memory/` directory is the full storage. All nicknames go in `memory/glossary.md`, along with the complete list of acronyms and terms. A person is recorded in `glossary.md` plus `people/{name}.md`, and a project is recorded in `glossary.md` plus `projects/{name}.md`. The team lead should therefore open the glossary, where the skill's sample format keeps a table headed "Nicknames → Full Names".